**View (MCP Apps in Claude)**

A view is one rendered instance of an MCP App's UI in Claude. When a user opens the app from an entry point, such as its listing on the Artifacts page, the view begins with no request from the user and no existing conversation behind it. On the web, each time a user opens the app from an entry point, it opens in a new conversation.